Before adding a repository to a Claude Tag Bundle so that Claude can use it from Slack, confirm two things on the GitHub side: the repository belongs to a connected GitHub organization, and it is within reach of the installation there. Both are required when you add it with the beta Claude Tag API, which serves Claude Enterprise organizations only. The component whose installation sets that reach is Claude's GitHub App.